Tomás runs partner integrations at a software firm, and his client's team also has Claude in Slack. In the channel the two companies share, he hopes the client's assistant can post questions and his firm's assistant can answer them with no person in between. The client's Claude posts, and his firm's Claude never responds.

A channel shared with another company is a Slack Connect channel, and there Claude Tag doesn't reply to the other company's Claude, even when it has been turned on for the channel. The two companies' settings also stay separate: each company's settings decide only whether its own Claude answers. Tomás's administrator can't switch the client's Claude on or off, and the client's settings don't govern his firm's Claude.

People can still ask. Where his firm's Claude is turned on and its access restrictions allow it, someone from the client company can mention `@Claude` and get an answer.